An analytical chemist scans a new binder sequence for short motifs likely to change chemically during storage, and wants to know which deserve attention first.

The thresholds reference of Anthropic's binder-gauntlet skill ranks such chemical-liability motifs. Asn-Gly is by far the most labile deamidation motif, and Asp-Gly is the most labile isomerisation motif. The ranking rests on antibody forced-degradation data: Lu et al. (mAbs 2019) tested 131 antibodies carrying clinical-stage variable regions at low and high pH, and Sydow et al. (PLoS One 2014) is cited alongside.

Finding the motif does not settle the rate, because rates depend on local flexibility and exposure. When he finds Asn-Gly twice in the sequence, he needs to look at the structure around each occurrence, and to remember that the underlying measurements were made on antibodies.